**Building a tool list by hand in Python**

A translation agency localizes product manuals with Claude Managed Agents (beta) in a self-hosted sandbox environment. The Python developer has claimed a work item, held in `work`, and wants the agent to get shell and file tools along with its skills. She has nothing yet to hand to the piece that executes tool calls.

That piece is the session tool runner, `client.beta.sessions.events.tool_runner()`, which takes a list as `tools`. To build the list, set up `AgentToolContext`, the execution context for tool calls, yourself and pass it to the agent toolset function:

```python
from anthropic.lib.tools.agent_toolset import (
    AgentToolContext,
    beta_agent_toolset_20260401,
)

async with AgentToolContext(
    workdir="/workspace", client=client, session_id=work.data.id
) as env:
    tools = beta_agent_toolset_20260401(env)
```

Here `client` is her Anthropic SDK client. With `/workspace` as the working directory, skills are downloaded to `/workspace/skills/<name>/`.